A monitoring script on Claude Platform on AWS might enumerate environments and then check work statistics for each. Enumerating them with `GET /v1/environments` requires the AWS IAM action `aws-external-anthropic:ListEnvironments`. The statistics call, `GET /v1/environments/{id}/work/stats`, needs a different action, the same one used to read an environment (`GET /v1/environments/{id}`), list its work items (`GET /v1/environments/{id}/work`) and fetch one item (`GET /v1/environments/{id}/work/{work_id}`). That action is `aws-external-anthropic:GetEnvironment`.